A pull request at a food bank switches on attachments for its grant-application agent and sets the approval hook to `null`, with the comment "fill in later." The reviewer wonders whether that is harmless.

It isn't. The agent uses the TypeScript SDK's browser toolset (beta) with `claude-sonnet-5`. Two members, meaning named browser actions, are gated: `javascript_exec` and `file_upload`. Both are off by default, and enabling either without a `confirm` callable makes the constructor raise a configuration error, in Python as well as TypeScript. TypeScript's `confirm: null` avoids the error, but the SDK then refuses every call to any member, including `navigate` and `left_click`.

```typescript
// Constructs without error, then every call is refused
const browser = new MyBrowser(backend, {
  configs: { file_upload: { enabled: true } },
  confirm: null
});
```

The fix is a real callable returning `true` or `false`, plus a `filePolicy`, which uploads also need.